**New to this: can I send pictures, audio clips or files in a user message when talking to Claude with the OpenAI SDK?**

Pictures work, while audio and files fail. For messages with the `user` role, Anthropic's OpenAI SDK compatibility layer for the Claude API fully supports `content` as a plain string, array parts of type `text`, and the `url` of an `image_url` part.

Two fields are ignored: an image's `detail` sub-field and the message's `name`. Parts of type `input_audio` or `file` are handled more strictly, and including either returns a 400 error. For PDF processing, use the native Claude API.